**Q: I gather Bun had an edge in its Rust port because its tests weren't written in Zig. Correct? And what did Mike Krieger do without that?**

Correct. For Bun's migration from Zig to Rust, Jarred Sumner had a large test suite written in a third language, TypeScript. Anthropic's July 16, 2026 guide to code migrations with Claude Code notes that this will not be the case for most projects. For his Python-to-TypeScript port, Mike Krieger created his own check, a parity harness of seven real-world scenarios for comparing the port's behavior with the original's. He treated any change in behavior as a bug to be fixed.